Context size does not separate the current Claude models, since all four offer 1M tokens of context and 128K tokens of synchronous Messages API output. Price does. The lowest base rates, from $0.10 input and $0.50 output per million tokens, belong to Claude Haiku 5.5. At $2 / $10 sits Claude Sonnet 5.6, at $4 / $20 Claude Opus 5.6, and at the top, $8 / $40, Claude Fable 5.2.